Receptionists at a car dealership keep a video sales page open all day, and by afternoon the browser tab is using far more memory than it did in the morning. The dealership's web developer wants to know where it goes.

For the Zoom Meeting SDK Web, the troubleshooting guide in the partner-built Zoom plugin lists three causes of browser memory that grows over time: multiple SDK instances, not cleaning up on unmount, and event listeners that are never removed. Its solution is an option passed during initialization that provides automatic cleanup:

```javascript
ZoomMtg.init({
  leaveOnPageUnload: true,  // Auto cleanup
});
```

The developer sets `leaveOnPageUnload: true` and reviews the page for duplicate instances, missing unmount cleanup and leftover listeners.